External sharing and email invitations outside your organization are two controls over sharing Claude artifacts beyond your organization. On Team and Enterprise plans, an owner decides whether users can share artifacts outside the organization. Team plans begin with outside email invitations (a beta feature) switched on. External sharing begins switched off on a Team plan, with one exception: a Team that was created by upgrading a Pro, Max, or Ultra account in place.